**Making a Claude chat application feel responsive**

A developer who wants users to start reading an answer while Claude is still writing it needs the reply delivered in small pieces as they are produced. Waiting for the finished message leaves the screen empty apart from a spinner, sometimes for 10-30 seconds. Showing each chunk of text as it is generated replaces that gap with a reply that visibly builds up. The Claude API feature that provides this incremental delivery is called response streaming.